An intake tool at a landscaping-software vendor lets staff drop in the zip they downloaded from their Git host, then forwards it to Claude Enterprise for a pre-connection check. The developer planned to unpack and repack each file to strip its outer folder. That step is unnecessary: the Plugins API's `validate_archive` accepts contents at the root of the `.zip` or inside one wrapping folder, which is what a Git host's download produces.

Two other rules are worth testing before upload. The file may be at most 32 MB, and it may use only DEFLATE or STORE compression.

For an archive downloaded from a Git host, the report's `commit_sha` is whichever commit the host wrote into the ZIP comment field, if it wrote one. That value is not verified, so the tool should display it as a hint and not as proof of what was validated.